The **Availability** section on a Claude feature's page lists the offerings that support that feature by name. It answers whether the feature works on Claude Models on Google Cloud (Anthropic managed), on Claude Models on Google Cloud (Google managed), or on both. To reach a given feature's page, start from the Features overview.